An agent on a self-hosted sandbox runs a bash command, then looks something up online with a built-in tool. The command executes on your worker, the program you host. The lookup does not touch your sandbox at all. Claude Managed Agents (beta) runs its web fetch and web search tools on Anthropic's side, whichever environment the session uses.